**Q: I've used Skills and Connectors with Claude in Excel. Do I have to learn a different system for Word and Outlook, and set it up somewhere inside each app?**

No. Connectors (links to external tools) and Skills (reusable task recipes) behave the same way in Claude for Excel, Claude for PowerPoint, Claude for Word, and Claude for Outlook. If you sign in directly with your Claude account, you enable both in your Claude settings.

The setup differs if your add-in connects through a third-party platform such as Amazon Bedrock, Google Cloud Vertex AI, Microsoft Foundry, or an LLM gateway. In that case, connectors are the MCP servers your admin configures, and Skills from your Claude settings aren't available, although built-in, admin-provided, and uploaded skills are.